# The redesigned Code tab in Claude Desktop: two release dates

The Code tab of Claude Desktop was rebuilt in v2.42304.0 (2026-10-15), and third-party (3P) deployments received the new design in v3.1623.0 (2026-10-20). The first release marked each feature below as not yet available in 3P deployments.

**What v2.42304.0 introduced.** The session rail is a column of cards to the right of the conversation, including environment, context, connectors, outputs, changes, servers and background tasks. Right-clicking a card's header picks the visible cards, and the Show session rail button at top right brings back a hidden rail. Context usage moved into the rail's Context card, and on plans with usage limits the ring under the message box switched to plan usage.

An environment is a saved starting point for a session: a folder, SSH host, cloud environment or Remote Control machine, with a worktree and branch setting for each folder. "Save as environment" at the top of a session saves where it started.

In local sessions, `/btw` began opening a side chat in a pane beside the session, one tab per side chat. Permission requests and questions left their place above the message box and appeared in the conversation.

**What v3.1623.0 gave 3P deployments.** These deployments gained the New session page, the session rail, sidebar grouping by environment and the pickers under the message box. Their saved environments covered folders and SSH hosts. Sessions also gained Claude's plan, a next-step box at the end of a turn, suggested next actions, `/btw` side chats in a pane, and permission requests, questions and suggested tasks inside the conversation.

Four things remained unavailable in 3P deployments at that release: Anthropic-hosted cloud environments, Remote Control, voice input and worktrees for extra folders.